**Q: Can I save time with a `*.` wildcard in `allowed_hosts`? Our pages live on a shared hosting domain.**

Avoid it. Two rules guide the `allowed_hosts` list of a `limited` cloud environment in Claude Managed Agents (beta). First, list only hosts you operate or trust. Second, stay away from `*.` wildcards and from shared-hosting domains where anyone can publish content. A wildcard on a shared domain runs into both rules.

The reason is that access is granted by host, uploads included, and a prompt injection could use any reachable host to copy files out of the sandbox. Name an exact host on a domain you operate, such as `help.example.com`.